**`status` and `assessment` in `content_scan`: the response they produce**

`status` and `assessment` within a version's `content_scan` determine how the Claude Enterprise Plugins API answers a request to serve that version while content scanning is on:

| `content_scan` | Response |
| --- | --- |
| `null` | Allowed |
| `completed` with `pass` or `warn` | Allowed |
| `processing` | `409 scan_pending` |
| `completed` with `fail` or `unknown` | `400 scan_failed` |
| `errored`, `reason` not `scan_unavailable` | `400 scan_failed` |